In the Claude marketplace on claude.com, the Verified developer tier marks plugins whose developers have had their identity verified by Anthropic. One developer holding that tier is Lex from SigmaStudioz. Lex's negotiation-strategy plugin, which can be added to Claude from its marketplace page, carries the Verified label and is called What If the Tactician Built This.